**Decision guide: does Wiley Scholar Gateway fit your research task?**

Wiley Scholar Gateway is a connector offered through the Claude marketplace. Three questions help in judging whether it suits a piece of research done with Claude.

**1. Do you need to check the claims in a response?**
This is the need that the marketplace listing addresses most directly. It says that Wiley Scholar Gateway lets users confirm that claims rest on sourced research, so that work done with Claude's assistance meets professional research standards. If you expect to trace statements back to publications, the listing describes the connector as built for that check.

**2. Do you want peer-reviewed support with links?**
By the listing's account, Claude can use the connector to write responses grounded in peer-reviewed sources. The citations are described as verifiable and come with DOI links. A DOI (digital object identifier) identifies one particular publication, which gives you a route from a claim to the work behind it. The literature searched is current work from Wiley journals, so consider whether those journals cover your subject.

**3. Is the tool set enough for your purpose?**
The connector's list of tools has two entries:

- `search_wiley_fulltext`
- `getUsageLimit`

Compare what your task requires against these two tools before you use the "Add to Claude" link on the Wiley Scholar Gateway listing.